A home-renovation advice bot trims long chats by deleting the oldest messages, and it loses the room measurements given at the start. Its developer wants the early part condensed and the latest exchanges intact.

Keep-tail compaction on the Claude API does this: older turns are summarized, and recent turns follow the summary word for word. It is in beta on select models, including Claude Opus 5.6. With the Python SDK, `history` as the message list and `SYSTEM` as the system prompt:

```python
KEEP_TURNS = 2
split = -2 * KEEP_TURNS
older, recent = history[:split], history[split:]
summary = client.beta.messages.create(
    model="claude-opus-5-6",
    max_tokens=16000,
    system=SYSTEM,
    betas=["compact-2026-09-04"],
    messages=older,
    compaction={"type": "summarize"},
)
if summary.stop_reason == "compaction":
    history = [{"role": "assistant", "content": summary.content}, *recent]
```

The slice sets the cut, and only `older` is sent for summarizing. The history is swapped only when `stop_reason` is `"compaction"`.